Ravi, a bookkeeper, started a year-end ledger export from a claude.ai chat. The job stopped to ask which currency to use, and he closed the pop-up by accident. Now he worries that he has to begin again.

His export is an MCP task, a long job that a connector's Model Context Protocol (MCP) server runs itself. When one asks a question in a claude.ai chat or a Claude Code cloud session, you select **Allow** if a permission prompt appears, then answer in the form that opens.

A denied prompt, or a form closed before answering, leaves the task waiting. Ravi can ask Claude to show the question again.

Answering isn't possible in the **Cowork** option, Claude Code's cloud scheduled tasks, or recurring work scheduled from a chat or Cowork. If Claude reports that the question cancelled the task, restart it from an interactive terminal session.